**Q: Does a fresh compaction exempt tool or system prompt changes from the thinking-block prefix check?**

It did not in Anthropic's November 9, 2026 test on Claude Opus 5.5 and Claude Fable 5.2. The Claude API requests used adaptive thinking, `high` effort, no caching, one tool, `tool_choice` set to `none`, and `prefix_mismatch_behavior` set to `"error"`. Compaction, which summarizes the context at a token threshold, produced a reply with a compaction block followed by a thinking block. When the next request sent that reply back, adding one tool to `tools` returned a 400 error, and so did rewording the system prompt. Both edits also returned the 400 in a conversation with no compaction. Each model ran one conversation of each kind.